Which change should come first for an agent that rewrites old database queries over long runs on the Claude API? Its developer has six cost-cutting ideas on a whiteboard and one afternoon. She also assumes that whatever she picks is a temporary measure, to be removed once the quarter's budget recovers.

Prompt caching is the first lever to apply, and it stays on permanently. It reprices input that is already cached to the model's cache-read rate, a small fraction of base input that differs by model. As a free win, it lowers spend without lowering output quality.

In Anthropic's measurements it was the largest single lever on every model and benchmark tested, cutting agent-loop cost several-fold at high hit rates. Those results are directional, so she should measure her own agent. A workload made mostly of unique per-request payload gains little, because that payload can never cache.